**The invoice agent never starts its background job**

A developer building an accounts-payable tool enabled parallel background work on her invoice agent, then searched for the endpoint that kicks it off. She found none.

In Claude Managed Agents (beta, header `managed-agents-2026-04-01`), this feature is dynamic workflows: the agent writes a program that runs many agents in phases, and the server executes it as a workflow run. Enabling `workflows` in a `multiagent` block of type `multiagent_20261001` only makes runs possible. Whether and when one starts is the agent's decision.

She has two ways to steer it. A system prompt instruction can describe when a run is wanted. Or she can create a session as she would for any agent, describe the invoice batch in a `user.message`, and ask for a run right there. Amazon Bedrock doesn't offer the `multiagent_20261001` type.